**Q: Honest question: what do I actually gain from async tools on the Claude Messages API? Isn't Claude just idle until my build finishes either way?**

It doesn't have to be idle. Once you've answered the build call with a `tool_result` whose `status` is `"running"`, Claude can do three things while the build runs: call your other tools, tell the user what's happening, and answer the user's next message.

Without async tools, the results of a turn arrive together, so Claude gets none of them until the slowest call returns. If one turn reads a file and starts a five-minute build, the file's contents are held back for those five minutes. With a running result for the build, you can return the file's contents immediately and send the build's outcome later.